At four in the afternoon, an engineer on a museum ticketing product rewrites the instructions for the group-bookings agent and runs a dozen trial conversations. A demo is scheduled for five, and he wants an independent look at those conversations before then. Tomorrow is too late.

His agents run on a self-hosted Claude Managed Agents server with risk detection turned on. With this feature, Claude reviews agents' sessions in a daily check, looking at each new or changed session for risky behavior. The daily rhythm needs no action from him, and he doesn't have to wait for it either. He opens the console on his server and clicks **Run check** to check now. The reviews are calls to Claude Haiku 5.5 through his inference provider and are billed to his organization, and checks skip very large sessions.